Three GET routes are all that the Viewer role (`roles/claude.viewer`) can call for agents on Claude Models on Google Cloud (Anthropic managed). Listing agents through `GET /v1/agents` passes on `agents.list`, whereas fetching one through `GET /v1/agents/{agent_id}` or its versions through `GET /v1/agents/{agent_id}/versions` passes on `agents.get`. Writing needs Google Cloud IAM permissions that Viewer lacks: a new agent from `POST /v1/agents` requires `agents.create`, and a change through `POST /v1/agents/{agent_id}` requires `agents.update`.